Ten seconds is the buffer between the moment a cached Zoom token leaves Redis and the moment the token itself expires, in the Server-to-Server OAuth caching example of the Zoom plugin for Claude. The example lists this buffer as a benefit that prevents race conditions. It comes from subtracting 10 from the `expires_in` value that Zoom returns:

```javascript
await redis.setex('access_token', expires_in - 10, access_token);
```

That line is the body of the `setToken` function in `utils/token.js`.